**Decision guide: answering Claude's tool calls in an async tool loop**

With async tools on the Claude Messages API, a slow call gets a `tool_result` with `status: "running"` first and its outcome later, as a late result. Claude has two ways to wait for that outcome: it calls the `wait` tool that you declared in `tools`, or it simply ends its turn. A loop has to cope with both, and it must keep going after an ended turn while a call is still running. Anthropic's example Python loop settles the tool-call cases like this.

**Is it a slow tool, such as `run_tests`?** Start the work and reply immediately with a running result.

**Is it a quick tool?** Run it and reply immediately with a final result. A test run still in progress is no reason to delay.

**Is `wait` the only call, with nothing running?** Reply immediately.

**Is `wait` the only call, with something running?** Hold it, which means leaving it unanswered. The hold ends when a running call finishes or the time limit passes. At that point, one message carries both the answer to the wait call and the late results.

**Did `wait` arrive alongside another tool?** Answer all of the calls at once, including `wait`. A hold here would keep the other tool's first result from reaching Claude.

Whenever the loop answers calls, it also includes any late results that are ready at that moment in the same message.